A status light on a print shop's order board only has to list bulk Claude jobs. While testing, the developer notices that its "read-only" role can also download files from an unrelated workspace.

That is how the `Get*` and `List*` wildcards work on Claude Platform on AWS. `AnthropicReadOnlyAccess`, `AnthropicInferenceAccess` and `AnthropicLimitedAccess` all include them, and they allow reading every API resource except those under Safety Cases. This covers all content in every workspace: file contents, skill contents, batch results, session conversation history and memory store contents.

Narrowing the role means replacing the managed IAM policy with a custom one that lists only the needed actions:

```json
{
  "Version": "2012-10-17",
  "Statement": [
    {
      "Effect": "Allow",
      "Action": "aws-external-anthropic:ListBatchInferences",
      "Resource": "arn:aws:aws-external-anthropic:us-west-2:123456789012:workspace/wrkspc_01AbCdEf23GhIj"
    }
  ]
}
```

With an API key rather than SigV4, the role also needs `CallWithBearerToken` allowed on `Resource: "*"`.